**A `screenshot` call arrives and I've declared both browser use and computer use. How does my code know whether to capture the page or the desktop?**

Read `toolset_name` on the `tool_use` block. Calls meant for Claude's browser use tool carry `"toolset_name": "browser"`, and that field is what separates them from a computer toolset member or a custom tool that happens to share the name. Route on `toolset_name` and `name` together.

The setup itself is supported. A Messages API request can list the `browser_toolset_20260801` entry in the same `tools` array as your own tools, other Anthropic-provided tools, and the computer use tool. For computer use, any version works as long as the model you're calling accepts it.